**Why a block on an enabled connector has no effect yet**

An administrator of a Claude Enterprise organization blocks a directory connector that the organization currently has enabled, and the block does not take effect. This is expected. Removal of the connector is what brings such a block into force; until then it waits. The object in question is a Connector Request Block, which prevents members from asking for a connector, and it is set through Set Connector Request Block in the Claude API's beta Connectors API.